**Required headers for EFS storage calls over cURL?**

*Raw cURL, no SDK. Setting up customer-owned storage on Google Cloud Storage for Enterprise Frontier Safeguards through the Admin API. Which version and beta headers?*

Two headers go on each of those requests, with these exact values:

```
anthropic-version: 2026-10-21
anthropic-beta: efs-2026-10-01
```

Enterprise Frontier Safeguards (EFS) is in beta, and `efs-2026-10-01` is its beta header value. With cURL you add both lines yourself on every Admin API call in the Google Cloud Storage setup, including the workspace requests that attach or detach the bucket. If you're adapting an older script, check that its `anthropic-version` value is `2026-10-21`. Authentication is separate: these requests also need an access token with the `org:admin` scope, from an account that has the admin role.